# Postmortem: an agent that rewrote its tool list every turn

**Background.** A project-management agent on the Claude API used prompt caching, with a `cache_control` breakpoint on its tool definitions. It ran on a model with preserved thinking and sent earlier thinking blocks back with each request. To keep the prompt small, the application inserted and removed entries in the `tools` array according to the topic of each user message.

**Observed effects.** Turns that followed a tool swap lost their cache hits, and some of those requests failed with a 400 error.

**Cause of the cache misses.** The cache is a prefix ordered `tools` → `system` → `messages`. Altering one level invalidates it and whatever follows, so modifying tool definitions wiped all three caches. For comparison, toggling web search or citations invalidates the system and messages caches.

**Cause of the errors.** On models with preserved thinking, an edit to the tools, the system prompt or an earlier message invalidates the thinking blocks that come after the edit. A request that returns those blocks can be rejected with a 400. Modifying a tool definition and adding the web search tool are both edits of this kind.

**Remediation.**

1. The team fixed a small group of always-loaded tools and cached it.
2. The remaining tools were marked with `defer_loading`, which keeps them out of the system-prompt prefix.
3. Tool search now lets the model find a deferred tool when one is needed. Its definition is appended to the conversation history as a `tool_reference` block, and the prefix stays as it was, so every turn keeps the same cache hit.
4. Any other change to tools or instructions is now made by appending a message, which avoids the 400 error.